# Review notes on a proposed plan for a late MCP defect

A contributor drafted a plan for a critical security vulnerability found in the Model Context Protocol (MCP) specification after hard freeze, the stage that starts 1 month before release and admits only critical fixes. Each line of the draft is followed by the reviewer's comment.

> "The review window has closed, so no vote is possible."

A critical-fix vote can be held outside the review window. The primary release manager opens it as a recorded vote of all eligible Core Maintainers.

> "We can quietly close the vote after three days."

The primary release manager may cut the seven-day voting period short, but not quietly. All eligible Core Maintainers must be notified of the new deadline and of why it was chosen.

> "If the fix proves unsafe, we delay the release."

The remainder of the specification ships on schedule. When a defect has no safe fix before the release, the affected feature can be taken out together with the changes that depend on it.

> "Dropping the feature needs no approval."

Removal goes through the same procedure and the same vote as a critical fix, so more than half of the Core Maintainers have to approve it.

> "The full record goes public when the vote ends."

Security-sensitive details are handled by the security disclosure process. While an embargo lasts, the record of the decision and validation stays in a restricted channel. Publication comes when disclosure permits it.